# Decision guide: what to register in Microsoft Entra ID for Claude Code

Administrators who manage Claude Code from the Enterprise Admin Console often have an Entra app registration for Claude Desktop already. Whether the terminal needs more depends on what developers sign in to.

**Do developers sign in through Entra ID to a gateway or an Amazon Bedrock proxy, or with in-app Workforce Identity sign-in?**
Then the terminal needs its own redirect URI. Add `http://127.0.0.1/gateway-sign-in/callback` under **Mobile and desktop applications**, in the application that serves the same sign-in for Claude Desktop. If the portal rejects it, enter it in the app manifest as a redirect URI for a public client (mobile and desktop). Keep the Claude Desktop URI beside it, since that one doesn't work for the terminal.

**Do they use in-app Entra ID sign-in to Microsoft Foundry?**
Look at **Entra ID sign-in flow**:

| Flow | What to do |
|---|---|
| `device-code` or empty | Register nothing new. The app registration needs **Allow public client flows**, as for Claude Desktop. |
| `browser` | Register nothing new. Claude Code uses the existing `http://127.0.0.1/callback`. |
| `broker` | See the next question. |

**Is Entra ID sign-in flow or Workforce Identity sign-in flow set to `broker`?**
You have a choice. You can allow browser sign-in in place of the broker, which needs a redirect URI ending in `/gateway-sign-in/callback`, and only then does Claude Code 2.1.345 and later sign developers in. Otherwise, each developer keeps using their own Azure or Google Cloud credentials.

If you allow browser sign-in, do the setup now but hold its last step, **Turn on both switches**, until you turn on sign-in from Claude Code. Where that sign-in is already on, tell developers first and then take the last step.